A file reference is all that a connector call's `input` shows when the connector text was kept in a file. This applies to local session transcripts, which the Claude Compliance API returns to Claude Enterprise organizations for sessions on users' machines. The text in the file isn't returned with the call. A result that was saved to a file is reduced in a similar way, to the file's path and a short preview.